**I added the client-side fallback middleware, so every call my app makes to Claude is covered now, correct?**

Not necessarily. The client-side fallback middleware for the Claude API handles only calls to the beta Messages methods, so a call made any other way gets no fallback from it. A request can also skip fallback because of where it originates: a retry handler, a background worker, or a subagent may send it without fallback, even though the rest of your app has it set up. Such a request returns its refusal (`stop_reason` of `refusal`) without another model being tried. Review each code path that sends requests, and retry leaked refusals on another model yourself if the category allows it.